`blockReadsOutsideWorkingDirectories`, a Claude Desktop managed setting, changed in v19.39161.1 (2026-12-17) for sessions in Auto mode on Anthropic's API. In that case Claude Code no longer asked about shell commands that may read outside the session's folders. Auto mode's safety check decided on them. The reported change named both conditions, Auto mode and Anthropic's API.